**Reading and subscribing to an MCP server's resources**

Checking what content an MCP server exposes, which MIME type each item has, and what a read returns takes one screen in the MCP Inspector web client. Resource templates appear there too, with descriptions, and content loads when you select an entry. If the server supports subscriptions you also get **Subscribe**, though its mechanics depend on whether the connection is legacy era or modern era. That screen is the Resources tab.